**The `PostCompact` and `StopFailure` hooks in Claude Code**

`PostCompact` and `StopFailure` are Claude Code hook events, meaning points in a session at which hooks fire. `PostCompact` was added in version 2.1.76 (March 14, 2026) and fires after compaction completes. `StopFailure` followed in version 2.1.78 (March 17, 2026) and fires when the turn ends due to an API error, such as a rate limit or an auth failure.